The `k12-lesson-plan-creation` skill, one of Anthropic's agent skills for K-12 teachers, opens its typical grades 3–5 English language arts lesson with two phases. In the Launch, one focused prompt activates prior knowledge, and students are left to grapple with the text fresh. Close Reading follows, using an anchor text (the lesson's central text) at grade-level complexity with no leveling. Students read it first for the gist and then a second time with an assigned annotation purpose.